The right response to a refused customer-paid Claude request depends on its status code. Retrying with backoff, and keeping the failure out of the customer's view, suits a 503, which may be returned while Anthropic can't confirm that the customer is billable. Asking the customer to review limits and billing in the Claude Console suits a 402, returned for a reached spend limit or a current inability to bill, such as empty credits or suspension. Any other billing reason yields a 403. Under the linked billing beta, the platform isn't charged for a request refused because its customer can't be billed.